**Q: The Zoom Windows Meeting SDK has so many features that I don't know where to start. Is there a repeatable process for adding any one of them?**

The Zoom plugin in anthropics/knowledge-work-plugins offers one in its SDK architecture guide, which calls it a "universal recipe". It has six steps:

1. Find the feature's header file.
2. Identify the interfaces, one for event callbacks and one for the controller's actions and queries.
3. Implement the event listener, the class that receives the callbacks.
4. Get the controller with `meetingService->Get[Feature]Controller()`.
5. Register the listener with `SetEvent` and use the controller's methods.
6. Test incrementally.

The guide presents these steps as applying to any feature. Its worked examples for audio, chat and screen share detection each read the header first, then write a listener, then get the controller and register it.